Anthropic's single-agent-loop-kit gives several rules for the tools built when a subagent is folded into the main agent. Tools are grouped by what the user wants, not by API, so three endpoints the subagent always called in a row become one tool. Tools return raw results, letting the main agent see the data instead of another model's summary of it. And if another subagent already wraps the same API, the main agent needs that tool only once.